Designing a fixed template for test data before looking at the application is the wrong order of work when evaluating a Claude app. Features consume different things, so the first job is to check what the code receiving each request (the entry point) needs in order to run. If it needs only text, which is often true, a plain prompt string is enough. Whatever that code takes in, packaged once per example, is the eval case.